A freelance developer has written a bundle of date-handling routines for other programs to call. He wants to release it as free software, yet he would also like makers of proprietary apps to be able to link to it.

The appendix to the GNU General Public License version 3 (GPLv3) states that this license "does not permit incorporating your program into proprietary programs." It adds that if the program is a subroutine library, as his is, the author may consider it more useful to permit linking proprietary applications with the library. An author who wants that is told to use the GNU Lesser General Public License instead, but first to read https://www.gnu.org/licenses/why-not-lgpl.html. This guidance closes the GPLv3 text reproduced in THIRD_PARTY_NOTICES.md in Anthropic's anthropics/skills GitHub repository, where the license is included for FFmpeg 7.0.2.